A two-person team sells a menu-translation tool to restaurant chains. One chain has set up its own storage bucket and encryption key, and the founder wants to point that chain's Claude workspace at them by clicking through a web page instead of writing a script.

The Claude Console handles this for Enterprise Frontier Safeguards (EFS) on Claude Platform. With the Organization Admin role, an approved user profile for the chain, and the bucket already connected, the founder opens the Workspaces page and follows **Create workspace**, then selects:

- **Use this workspace exclusively for one of your customers**
- **Enterprise Frontier Safeguards**
- the chain's bucket, for both storage settings
- the chain's key, if there is one

Two of these choices are final. The workspace's customer can't be changed or removed later, and attaching a key is permanent. Access Transparency also turns on permanently for the workspace.